**Opening the Claude for Desktop MCP settings in an editor**

To tell Claude for Desktop about a Model Context Protocol (MCP) server, you edit one JSON file inside a folder named `Claude`. With VS Code installed, these commands open it on each platform:

```bash
# Linux
code ~/.config/Claude/claude_desktop_config.json
```

```bash
# macOS
code ~/Library/Application\ Support/Claude/claude_desktop_config.json
```

```powershell
# Windows
code $env:AppData\Claude\claude_desktop_config.json
```

On macOS the folder name `Application Support` contains a space, which the command escapes with a backslash. The file is called `claude_desktop_config.json` on all three systems, and you must create it if it doesn't exist.